**One Ruby client, a different conversation ID on each request**

A single Claude API client often serves many conversations, so an OpenTelemetry conversation ID has to be settable on each call. The Anthropic Ruby SDK allows that: every `client.messages.create` call can state its own ID. Client-wide tracing settings go to `Anthropic::Client.new`, whereas the per-request ID is `conversation_id:`, placed in an `open_telemetry:` hash within `request_options:`.

```ruby
client = Anthropic::Client.new

message = client.messages.create(
  model: "claude-opus-5-6",
  max_tokens: 1024,
  messages: [{role: "user", content: "Hello, Claude"}],
  request_options: {open_telemetry: {conversation_id: "conv_42"}}
)
```